**How to send a message and answer approval prompts in Claude Managed Agents (Python SDK)**

These steps assume a client from `anthropic.Anthropic()` and an existing `session`.

1. Open the event stream first. A stream delivers only events that happen after it opens, so enter the `with` block before you send anything.
2. Inside the block, while the stream is live, send the `user.message` with `client.beta.sessions.events.send`.
3. Iterate the events and look for paused tool calls. An `agent.tool_use` or `agent.mcp_tool_use` event whose `evaluated_permission` is `"ask"` is on hold until you decide.
4. Reply with a `user.tool_confirmation` event that carries the paused event's `id` as `tool_use_id`.

```python
with client.beta.sessions.events.stream(session_id=session.id) as stream:
    client.beta.sessions.events.send(
        session_id=session.id,
        events=[{"type": "user.message",
                 "content": [{"type": "text", "text": "Review the auth module"}]}],
    )
    for event in stream:
        if (event.type == "agent.tool_use" or event.type == "agent.mcp_tool_use") and event.evaluated_permission == "ask":
            client.beta.sessions.events.send(
                session_id=session.id,
                events=[{
                    "type": "user.tool_confirmation",
                    "tool_use_id": event.id,
                    "result": "allow" if approve(event) else "deny",
                }],
            )
        elif event.type == "session.status_idle":
            if event.stop_reason.type != "requires_action":
                break
        elif event.type == "session.status_terminated":
            break
```

You write `approve()` yourself. It can put the question to a person or apply a rule of your own, and its answer becomes a `result` of `"allow"` or `"deny"`. If nobody is watching the run, send `"deny"`.

Expect these pauses under two permission policies. With `always_ask`, calls wait for your decision. With `auto`, a call waits when no determination was made for it, so an agent set to `auto` still needs the confirmation branch shown here.